# Which request shape fits your platform? Archiving a Managed Agents thread

The Archive Session Thread endpoint of the Managed Agents beta archives one execution thread within a session. Example requests exist for the Claude API, Claude Platform on AWS and Google Cloud (Anthropic managed). Choose the form by where the call is going.

| | Claude API | Claude Platform on AWS | Google Cloud (Anthropic managed) |
|---|---|---|---|
| Host | `api.anthropic.com` | `aws-external-anthropic.$AWS_REGION.api.aws` | `claude.googleapis.com` |
| Credential | API key as bearer token | AWS SigV4 signature | gcloud access token as bearer token |
| Workspace in the example | not sent | `anthropic-workspace-id` header | URL path |
| `Content-Length: 0` in the example | yes | no | yes |

**If you call the Claude API directly,** send `Authorization: Bearer $ANTHROPIC_API_KEY`.

**If you work on Claude Platform on AWS,** sign the request instead of sending a bearer API key. The example signs for the service name `aws-external-anthropic` with an AWS access key ID and secret, and it adds the session token in an `x-amz-security-token` header.

**If you work on Google Cloud (Anthropic managed),** the project and workspace ID sit in the path, as `/v1/projects/{project}/locations/global/workspaces/{workspace_id}/invoke/...`. The bearer token comes from `gcloud auth application-default print-access-token`.

Two headers do not depend on the choice. All three examples carry `anthropic-beta: managed-agents-2026-04-01` and `anthropic-version: 2026-10-21`. The empty-body header is where the examples split: the Claude API and Google Cloud requests state `Content-Length: 0`, and the AWS request leaves it out.